**A run ends with `error_max_turns` and no final response**

When a Claude Agent SDK run closes with a `ResultMessage` of subtype `error_max_turns` and Claude's final text is missing, the turn cap was reached before the closing response. That text-only response uses a turn (one pass through the agent loop) of its own, so the cap has to equal the tool-calling turns plus one. The option to adjust in the Python and TypeScript SDKs is `max_turns` / `maxTurns`.